**Why a Claude Tag Bundle's repository entry can change between reads**

Two reads of the same Claude Tag Bundle can show different repository entries even though nobody edited the Bundle. A rename on GitHub, of either a repository or the GitHub organization that owns it, is enough to cause the difference. The lists reflect GitHub's names at the moment of each request. This behavior belongs to Get Bundle Repositories in the Claude Tag API, a beta available only to Claude Enterprise organizations.